A museum archivist has an exhibition catalog as a PDF and wants a sharp picture of its cover for a slide. She knows a little Python and needs only the first page saved as a PNG.

The PDF skill reference in Anthropic's anthropics/skills repository shows how to do this with pypdfium2, a Python binding for Chromium's PDFium library:

```python
import pypdfium2 as pdfium

pdf = pdfium.PdfDocument("document.pdf")
page = pdf[0]
bitmap = page.render(scale=2.0, rotation=0)
img = bitmap.to_pil()
img.save("page_1.png", "PNG")
```

Pages are taken by zero-based index, so `pdf[0]` is the first page, her cover. In `page.render()`, `scale=2.0` gives higher resolution and `rotation=0` means no rotation. The call returns a bitmap, `bitmap.to_pil()` converts it to a PIL image, and that image's `save` method writes the PNG file.